Running dozens of cloud Claude Code sessions in a month is normal for Amara, a backend developer on an Ultra plan. Her month's overview left out an early database migration and described only the opening of a long refactoring session.

Both gaps match how Claude's monthly recap (Reflect; Free, Pro, Max and Ultra plans, memory on) reads Claude Code sessions and Cowork tasks that run in the cloud:

- If you ran many, only the newest are read, so older ones can be missing.
- For a long session, only the start is read, and in a few cases a long session is left out.
- A session can be missing if it couldn't be read when the recap was made.

Work that runs only on her computer isn't included, nor are cloud sessions where Anthropic can tell Claude used a tool on her computer, phone or browser.